**API keys and credentials from the Claude Science app**

API keys saved in the standalone Claude Science app for sites that a plugin lists don't come over to Claude, but they can be saved again there. On Team and Enterprise, the admin has to turn this on first. Claude doesn't use such a key while the site is in your allowed websites. Other saved credentials, such as passwords and API keys for sites that no plugin lists, don't come over and aren't available in Claude yet, though some services let you sign in instead.